A portfolio manager worries about what an AI tool does when a word in his question could mean two different things. Does it guess, or does it check? Kepler, the startup behind the Kepler Finance research platform, called this the clearest difference among the frontier models it benchmarked. When one term had two possible meanings, most models picked one and kept going, whereas Claude stopped and asked the analyst to decide, keeping a human in the loop. CEO Vinoo Ganesh explained why it counts: "That behavior matters more than any benchmark score. One wrong assumption early in a financial analysis breaks everything downstream." Anthropic reported this on April 30, 2026 without naming the benchmarked Claude version; in Kepler's pipeline, resolving ambiguity was assigned to Opus 4.7.